**Q: What files make up a vertical plugin in the anthropics/financial-services repository? I'm new to the layout and don't know what to expect in one.**

A vertical plugin bundles the skill sources, slash commands and MCPs for one FSI vertical, an area of financial-services work. Each lives at `plugins/vertical-plugins/<vertical>/` and has four entries:

```
plugins/vertical-plugins/<vertical>/
├── .claude-plugin/plugin.json
├── commands/
├── skills/
└── .mcp.json
```

`.claude-plugin/plugin.json` carries the plugin's metadata, `commands/` holds slash commands, `skills/` holds the skills, and `.mcp.json` is the vertical's MCP file. The `skills/` folder here is the source from which the named agents in `plugins/agent-plugins/` get their bundled copies.